A football club's data team runs a small server whose only job is judging uploaded scouting reports by their tags. It throws away everything else it receives, including passages from those reports, and the developer would like that traffic to stop.

With Inference hooks for Claude Enterprise, text extracted from allowed files reaches the organization's AI security server through prompt frames. Turning off **Check prompts and tool calls** stops those frames, so the server no longer gets that text. The tradeoff is broad: the server also receives no members' prompts, no tool calls and no text that an app puts in a message, and it checks none of them.

The server should still return a verdict for prompts, because **Test connection** and circuit breaker recovery checks send only a prompt. Organizations on a HIPAA-ready Enterprise plan, and a few other types, can't turn this switch off. File checks are in beta.